**Q: Was Anthropic's security team agreed from day one that Claude should choose its own investigation steps in CLUE?**

No, the team debated it. Jackie Bow, technical lead for Anthropic's Detection Platform Engineering team, said: "Early in CLUE's development, the team debated how much to constrain Claude's investigation paths." CLUE (Claude Looks Up Evidence) is the team's Claude-powered detection and response platform. Bow described the pull toward tight control this way: "The SOAR-era instinct said: build playbooks, define every step, make the process deterministic." The team ended up at a different position, in which Claude gets boundaries on the tools it can use and the data it can access, while the investigation strategy stays open.